**Keeping tool execution and services under enterprise controls**

An enterprise may want its own security and runtime controls to apply both where an agent runs its tools and to the services the agent connects to. Anthropic's May 19, 2026 announcement covered both cases for Claude Managed Agents. Tool execution can happen within the enterprise's established boundaries through self-hosted sandboxes, and the services the agent reaches can stay within those same boundaries through MCP (Model Context Protocol) tunnels.